**Which MCP Inspector version imports and checks Server Cards**

Adding a server from its published description, viewing that description next to the live connection, and testing how it is hosted are all possible in the MCP Inspector's graphical web client. The description in question is the Server Card (SEP-2127), a static JSON document about a remote Model Context Protocol server. All three abilities have been part of the web client since Inspector 2.21.0.